An ad promising a "huge welcome bonus" with no amount, or a match percentage with no cap, should be judged null rather than true or false in the Claude Cookbook content moderation example. An offer of "up to $2000 bonus" counts at its maximum and is true, while exactly $1000 is false. Other currencies are converted to USD approximately. These conditions, examples and edge cases make up the prose `judge` instruction of the derived field `signup_bonus_over_1000`, which belongs to a synthetic policy.